**How do I specify the seat tier on an API invite? And will it buy a seat if we're full?**

You can't specify one, and it won't buy one. On Claude Enterprise plans that draw members from a finite pool of seats, an invite created with the Admin API's `POST /v1/organizations/invites` picks its seat automatically, from the lowest tier that still has availability. The endpoint offers no tier parameter.

When every seat is taken, the request returns a 400 error and no purchase happens. To get past it, add seats through your organization's plan management, then send the invite request again.